`user.tool_confirmation` events settle approval in the Python reference custom tool loop for Claude Managed Agents: the first one processed for a call is the decision, regardless of sender. A second client or an earlier run of the process can therefore approve, and an allow closes any approval prompt still showing. The sender goes unchecked, so a script holding an API key, a Claude API access token or a self-hosted worker's cloud credentials could approve its own call. Keep those credentials out of its reach.

```python
{
    "type": "user.tool_confirmation",
    "tool_use_id": call.id,
    "result": "allow",
}
```